An employment attorney at a hospital group has just heard from HR that a complaint came in, but she has not yet boiled it down to a summary. Can she get the inquiry started anyway, or does she need a write-up first?

She can start either way. In the `employment-legal` plugin from Anthropic's claude-for-legal repository, the `investigation-open` skill opens an internal investigation matter, and its command is `/employment-legal:investigation-open`. The argument hint is "[brief description of the allegation]", and that description is optional.

With a description:

```
/employment-legal:investigation-open
Harassment complaint filed against a manager in the Austin office.
```

Without one:

```
/employment-legal:investigation-open
```

In the second case the skill asks for details, so she can supply what she knows when it prompts her.